# Choosing `legacy`, `auto` or `modern` in the MCP Inspector

Each server in the MCP Inspector has a protocol era setting that decides how the Inspector opens the connection. "Modern" refers to the Model Context Protocol as of its 2026-07-28 revision, and "legacy" to the protocol before it.

| Your situation | Era | What happens at connect |
| - | - | - |
| You want a clean transcript with no probe traffic | `legacy` (default) | A plain `initialize`, with no probing |
| You want a modern connection if available and a legacy one otherwise | `auto` | `server/discover` is probed first, and any non-modern outcome falls back to `initialize` |
| You want proof that a server speaks the new revision | `modern` | Exactly `2026-07-28` is pinned, with no fallback |

**Stay on `legacy`** for a legacy stdio server that may be silent when probed. A `server/discover` probe stalls against such servers, and it adds traffic to the recorded transcript that you came to read. These two costs are the reason `auto` is not the default.

**Pick `auto`** when you want to watch negotiation with a fallback and accept the probe in the transcript.

**Pick `modern`** when a quiet fallback would hide a problem. A non-modern server fails loudly under this setting.

Because `auto` and `modern` must be chosen deliberately, the **Protocol** tab reflects what your server would have seen from a client behaving as you configured.

**Trying another era once.** The Inspector's CLI and TUI take the era from the `protocolEra` field of the catalog or config file. To override it without editing the file, pass this flag, which lasts for a single run:

```
--protocol-era <legacy|auto|modern>
```